Rotating a connect token on a Claude Enterprise MCP tunnel has a fixed safe order. The connect token is the credential that the tunnel client in your tunnel stack reads at startup. First, an Owner (Owner or Primary Owner) creates the new token. Next, you move every install of the stack that uses the old token onto the new one. Last, the Owner revokes the old token. Revocation comes at the end because it disconnects any install that still depends on that token. This sequence is for routine replacement, and a leaked token is handled by the leaked-credential response.